Code that confirms which installation setting was removed from an organization-owned plugin must read the `plugin_id` and `target` pair, because a setting has no `id` of its own. A group target appears as `{"type": "rbac_group", "rbac_group_id": "rbac_group_..."}`, and the organization target appears as in the response below. The Claude Enterprise Plugins API returns this composite key from `DELETE /v1/organizations/plugins/{plugin_id}/installation_settings/{target}`, in an object whose `type` is `plugin_installation_setting_deleted`.

```json
{
  "type": "plugin_installation_setting_deleted",
  "plugin_id": "plugin_01Hq3vX8kZcN2mB7pR4tY9wL",
  "target": { "type": "organization" }
}
```